A pet-adoption matching site has a small Python utility that digs into nested dictionaries by key. Its developer wants to reuse it to check whether a Claude model can look at animal photos, having seen `"image_input": {"supported": true}` in a raw response. The utility crashes on its first step.

The raw HTTP response of the Claude Models API is nested JSON, but the Python SDK does not hand it over as dictionaries. Every field becomes a typed attribute, `capabilities` included, and bracket access raises `TypeError`. Dot notation is required:

```python
m = client.models.retrieve("claude-opus-4-8")

# m["capabilities"] raises TypeError

if caps := m.capabilities:
    print(caps.image_input.supported)
```

The JSON keys map to attribute names, so `image_input` and `supported` are spelled the same way in both forms. The `if` guard is there because `capabilities` can be `None`. Claude Opus 4.8 reports image input, or vision, as supported.